**Hit the complexity limits with strict tools: what do I try first?**

*Should I split the request right away, or is there something cheaper?*

Splitting comes last. When a Claude structured outputs request reaches the complexity limits or returns `Schema is too complex for compilation.`, work through these in order:

1. Keep `strict: true` only on critical tools, where a schema violation causes real problems. Simpler tools can rely on Claude's natural adherence.
2. Flatten nested structures where possible. Deeply nested objects with optional fields compound the complexity.
3. With many strict tools, consider dividing them among separate requests or subagents.

On Claude 5.5 and earlier models, also reduce the number of optional parameters. If a valid schema keeps failing, contact support and include your schema definition.